**+ > Connectors for a real tool call**

The **+ > Connectors** menu in a Claude chat turns on a custom connector, an MCP server added by URL, so that a developer can test a real call. With the connector on, the developer asks for something that needs one of its tools and approves the call when Claude asks. Two checks follow: on the server, that the request arrived with the expected arguments, and in Claude, that the result reads well.